An operations dashboard at a manufacturer tracks Claude Enterprise cloud sessions using only an incremental feed of recent activity. It still shows sessions as `active` after they were archived, and it keeps rows for sessions that no longer exist.

Polling the Compliance API's `GET /v1/compliance/apps/sessions/remote` with `order_by=updated_at` follows transcript activity. A status change and a deletion do not advance `updated_at`, so the poll reports neither. In rare cases, a session's activity time is recorded late or not at all, and the poll misses that activity with no error.

Alongside the poll, list every session in the default order (`order_by=created_at`) from time to time. Each entry carries its `status`, and deleted sessions are never returned, which lets the dashboard compare IDs with its stored rows. Fetching a transcript from `GET /v1/compliance/apps/sessions/remote/{session_id}/messages` does not depend on the activity time, so refetching can pick up what the poll missed.